**`ant auth logout` vs `ant auth logout --all`: is `--all` just the same thing looped over each profile?**

It goes further than that. In Anthropic's `ant` CLI, a profile holds stored credentials plus the organization and workspace that it signs in to. Plain `ant auth logout` touches only the active profile and removes only its stored credentials; the organization and workspace settings stay in place, so a later sign-in under that profile reuses them. Adding `--all` clears every profile, and those settings go too.

```bash
# Active profile's credentials only:
ant auth logout

# Every profile, settings included:
ant auth logout --all
```

Pick the plain form to drop one set of credentials and keep your setup, and `--all` for a clean slate.